End-of-day summaries and next-morning reports suit a data source that rolls activity up by day and usually catches up within 1 hour of the work being completed. A wall display meant to show Claude Code sessions as they unfold does not. The Claude Code Analytics API is the first kind of source: it returns only daily aggregates and offers no real-time metrics. For the live case, Claude Code's OpenTelemetry integration is the alternative to consider.